Which parts came off which work order? Where does a suspect quantity physically sit? What does a lot trace to? These questions all ask which records belong together, and the claude-for-manufacturing plugin answers them in one place only. Working them out from raw exports would mean redoing the join manually, the very labor the `data-consolidate` skill was built to remove. The single place is the consolidated dataset, where matching on six keys, normalization through a documented ladder and sorting of failures into eight mismatch classes all happen.